Yoodli's engineering team built several layers on top of Claude for its AI roleplay platform: persona design, evaluation rubrics, conversation memory, and integrations with customer-specific sales methodologies like Sandler and MEDDIC. Those methodologies are structured frameworks that define how reps qualify and advance deals. CTO Derek Sessions explained the division of labor this way: "Claude provides the core conversational intelligence, and our engineering work shapes it into a structured, realistic practice experience."